Keeping a key or key combination pressed for up to 300 seconds is possible in the Claude Messages API computer toolset. The time in seconds goes in `duration`, and the key or combination goes in `text`, written in the syntax that the `key` action also uses. Those two fields form `ComputerHoldKeyInput`, the input of the action named `hold_key`.

```
input: ComputerHoldKeyInput
name: "hold_key"
toolset_name: "computer"
```